**Q: I see Claude for M365 twice in Office. I think one is from the store and one was sideloaded. Are these two separate histories, and which should I keep?**

They are two entries with one history. When a Claude for M365 store install and a sideloaded manifest run at the same time, Office lists both, but they share storage. Each one opens `https://pivot.claude.ai` in Office's embedded browser, and the browser keys storage to that address instead of to the add-in ID.

Remove one of them to avoid confusion. The data belongs to the address and not to either entry, so the one that remains keeps reading the same store on your device.